Letting a paid Claude subscription lapse does not disconnect your banks. They stay linked until you unlink them yourself, which is why a person who has no plans to come back should do that while the plan is still active. After the plan ends, Claude stops reading the accounts in chats and the feature's page can't be opened. Resubscribing brings back the same banks and dashboard, possibly with a bank asking you to sign in again. These rules govern Personal Finance, in beta on Pro, Max and Ultra plans in the US.